The lookup flow of the memory-management skill in Anthropic's productivity plugin (repository anthropics/knowledge-work-plugins) is a three-step order that Claude is told to follow when decoding shorthand. First it checks `CLAUDE.md`, the hot cache of common people, terms and projects. If the term is absent, it searches `memory/glossary.md`, the full glossary. If the term is still not found, it asks the user:

```
3. If still not found → ask user
   → "What does X mean? I'll remember it."
```